A symlink named `innocent.txt` in a received folder cannot drag a credentials file or another corpus into the database of the Claude for Healthcare contracts skill, according to its README. The directory scan doesn't follow symlinks: it reports as excluded, and does not read, whatever isn't a regular file reached through regular directories. The root is canonicalized and must be a real directory. Most of the documents server's tools accept only names and ids, leaving filesystem paths to arrive in `servers/documents/src/ingest.mjs` through `corpus_register` and `corpus_prepare` alone.